Vetting a remote MCP server is the user's job. These servers, which companies deploy to give remote access to services and tools through the MCP protocol, are reached from the Claude API with the Anthropic MCP connector API. Anthropic's guidance has two parts. Users should review the security practices and the terms of each server before they connect, and they should restrict their connections to servers they trust. The review applies to every server individually.